# Diagnosing clicks that miss their target

When an agent built on the Claude API's computer use toolset (`computer_toolset_20260801`) clicks in the wrong place, check these four causes. The examples assume Claude Opus 5.5.

**Every click lands above and to the left of its target.** Your application probably downsizes screenshots and then applies Claude's numbers unchanged. Values in `coordinate`, `start_coordinate` and `region`, like the position that `cursor_position` reports, are pixels of the full-display screenshot you returned, counted from the top left. If you halve a screenshot in each dimension, `[300, 200]` means `[600, 400]` on the real display.

**Misses begin right after a `zoom` call.** The `zoom` member captures only `region: [x0, y0, x1, y1]`, the top-left and bottom-right corners, at full resolution, and fits the image within your usual screenshot dimensions without distorting its aspect ratio. Some handlers then map the next click into that region, which is wrong. Claude continues to address the full screenshot and never the zoomed image.

**Claude picks the wrong tab or file because the labels are blurred.** Claude zooms when asked about details that are illegible at default resolution: sidebar file names, tab titles, status-bar text, line numbers, button labels. If no zoom happens, replace a question about the whole screen with one about a particular element, such as "What is the title of the third tab?" Confirm as well that your environment can produce zoom images. The member is on by default, and one that can't be served should be withheld through `configs` instead of answered with errors.

**Clicks are imprecise with no clear pattern.** Look at the user turn's `content` array. Accuracy is better when the instruction text precedes the screenshot, so the target description arrives before the image is processed.